A form in an internal tool at a ski-resort operator lets staff launch a code-explaining agent on any of the company's projects. The developer wants to know which inputs must be mandatory and what happens when the rest stay blank.

Each project becomes a `github_repository` entry in the `resources` of a Claude Managed Agents session. Three fields are required: `type`, `url` (the GitHub repository URL) and `authorization_token` (a GitHub Personal Access Token with repository access). `mount_path` and `checkout` are optional. A minimal entry in the Python SDK looks like this:

```python
{
    "type": "github_repository",
    "url": "https://github.com/owner/repo",
    "authorization_token": os.environ["GITHUB_TOKEN"],
}
```

With both optional fields omitted, the repository's default branch is cloned to `/workspace/<repo-name>`. The form can therefore insist on a URL and a token, and treat location and branch as advanced choices that are left out when empty.